**Our monorepo takes ages to clone at the start of every session**

*I'm new to running Claude Code cloud sessions on our own machines. Most of the wait seems to be git downloading our huge repo. Is there some way to have it ready beforehand?*

Yes, it's called a pre-warmed checkout. On a Claude Code self-hosted runner (public beta on Team and Enterprise plans), the clone can dominate session startup for large repositories. When you have no `checkout` hook configured, the runner keeps one canonical clone per repository and reuses it across sessions. Supply your own clone at that same path and the runner skips the cold clone:

```
<base-dir>/<repo-owner>/<repo>
```

With `--base-dir /workspace` and the repository `acme/api`, that path is `/workspace/acme/api`.